# Troubleshooting Claude Code: Plans and Permission Prompts

### "I can't find Plan Mode."
Plan Mode, in which Claude Code researches a request and returns a plan before executing on code, is one of the options in the Shift + Tab menu. Press Shift + Tab repeatedly and watch the status bar. It is active when the bar shows "plan mode on".

### "The plan leaves out a file I expected Claude to change."
Do not accept it yet. Tell Claude what it missed, then read the new plan it produces. Comparing the files a plan names against the files you expected is a check to make before accepting.

### "I accepted the plan, but Claude keeps checking in."
This can be normal. Accepting a plan lets Claude work through it, but whether it checks in along the way depends on your permission mode, the setting that controls how much oversight you keep while Claude works.

### "I'm in Auto-accept mode and still got a permission prompt."
Auto-accept mode does not approve everything. It automatically approves file edits and common filesystem commands like `mkdir`, `mv`, and `rm`. Other commands still need your permission, so a prompt for one of them is expected.

### "Claude ran `rm` without asking me."
Check whether Auto-accept mode is on. `rm` is among the common filesystem commands that this mode approves automatically, along with `mkdir` and `mv`. Manual mode asks before every command and every file edit.

### "The plan finished and I want to know what happened."
At the end of the work, Claude Code lets you see exactly what Claude did and how it arrived at its conclusions.